Before handing her museum audio-guide project to a contractor, a developer writes a setup checklist. The guide's narrator is a saved, versioned definition on Claude Platform, holding a model, a system prompt and some tools. Her checklist covers the agent ID and the model ID, `claude-sonnet-5-6`. She remembers that the requests also need an opt-in value, but she cannot recall it.

The narrator is an agent configuration in Claude Managed Agents, which is in beta on every model. Using it requires one beta header:

```
managed-agents-2026-04-01
```

A beta header is how Claude Platform gives access to an experimental feature before it joins the standard API. The checklist should carry the value exactly as shown, date included. It is a requirement of agent configurations and is unrelated to her choice of `claude-sonnet-5-6`, so the contractor keeps the same value if the narrator later moves to another model.